A Claude Platform service account with the `developer` role cannot serve as the target of every Workload Identity Federation (WIF) federation rule. Where the rule carries the scope that grants access to the whole organization, the account's `organization_role` has to be `admin`. That scope is written `oauth_scope: org:admin` on the rule, and such rules are created in the Claude Console.